Fatima is reviewing a colleague's pull request at a film production company. The code takes a contractor out of one workspace in their Anthropic organization, and it passes the workspace's ID as the first argument. She flags that line.

In the Anthropic TypeScript SDK, the methods for a single workspace member take the user ID first, followed by a params object. All three are under `client.organization.workspaces.members` and act on /v1/organizations/workspaces/{workspace_id}/members/{user_id}. `retrieve` uses GET and `update` uses POST, and each returns a `WorkspaceMember`. `remove` uses DELETE and returns `MemberRemoveResponse`. The workspace ID comes first only in `list` and `add`.

```ts
const members = client.organization.workspaces.members;

await members.retrieve(userID, { ...params });     // GET    -> WorkspaceMember
await members.update(userID, { ...updateParams }); // POST   -> WorkspaceMember
await members.remove(userID, { ...removeParams }); // DELETE -> MemberRemoveResponse
```